A team making a grant-discovery tool for nonprofits has a lead agent that hands subtasks to helper agents. They added a plea for speed to the system prompt and are unsure whether it belongs there.

Anthropic's technique for showing an agent elapsed time, measured on the Claude API with Claude Opus 5.5, leaves the system prompt unchanged. Its sentence about time goes at the end of the task in the agent's first `user` message, after a blank line:

```text
Find open grants for rural literacy programs.

Time matters here: do not spend time that can be avoided, and the earlier a correct result is obtained, the better.
```

In a team, the same sentence also closes each helper's brief, meaning the instructions that the helper receives. The sentence is one of two changes; the other is a clock such as `[elapsed 252s]`, added before every request.